The Denodo MCP Connector, an extension that links Claude Desktop to a Denodo MCP Server, supports three authentication modes. The first is Basic Auth, which uses a username and password. The second is an OAuth bearer token. The third is the OAuth Authorization Code flow, in which the user logs in through a browser window.